`anthropic.BadRequestError` is the exception to catch for Agent Skill errors in the Claude API's Python SDK. Wrap the Messages call in `try`, check whether the error text contains `"skill"`, handle that case, and re-raise anything else.

```python
client = anthropic.Anthropic()

try:
    response = client.messages.create(
        model="claude-opus-5-6",
        max_tokens=4096,
        container={
            "skills": [
                {
                    "type": "custom",
                    "skill_id": "skill_01AbCdEfGhIjKlMnOpQrStUv",
                    "version": "latest",
                }
            ]
        },
        messages=[{"role": "user", "content": "Process data"}],
        tools=[{"type": "code_execution_20250825", "name": "code_execution"}],
    )
except anthropic.BadRequestError as e:
    if "skill" in str(e):
        print(f"Skill error: {e}")
    else:
        raise
```